During a debugging session on a Model Context Protocol (MCP) integration, personal information should be masked, credentials kept protected, and logs sanitized. Those three habits cover sensitive data. Permissions should also be verified, authentication checked, and access patterns monitored, which together cover access control. Sensitive data and access control are the two security considerations for MCP debugging.